The Claude Enterprise procedure for correcting an MCP tunnel domain or ID has default rules per deployment tool, which hold unless a step says otherwise. Helm commands use `values.yaml` and the name `mcp-tunnel`. Docker Compose commands run in the install's deployment directory. An install with another install name uses that name in place of `mcp-tunnel` in every step and command. Argo CD and `kubectl apply`, including Kustomize, follow the Helm instructions wherever the tool has none of its own.